No list of eligible models needs checking before you export server-side spans for Claude. On Claude Models on Google Cloud (Anthropic managed), on Claude Platform on AWS, and on the Claude API, a Messages API request or a Managed Agents session can be traced whichever model it uses. The feature behind this, which sends spans for model requests and tool use to your observability platform, is OpenTelemetry API tracing.